Nobody on Daniel's team wants to touch the prompt that has Claude write meeting summaries for their project management app. The last edit fixed one complaint and seemed to cause another, though no one could be sure, so the file now carries a comment saying "do not change."

A prompt evaluation pipeline removes the reason for that fear. It is automated testing that scores how well a Claude prompt performs, and it lets developers iterate confidently: after making a change, they can immediately see whether the change improves or hurts performance.

Daniel scores the current prompt, makes one edit, runs the pipeline again and compares the results. He keeps edits that raise the score and reverts those that lower it, so the team knows, instead of guessing, whether an improvement worked.